The Gmail connector's own documentation, as described in the Gmail inbox traps guide of Anthropic's Small Business plugin, says that label search takes label IDs rather than display names, and it points to `list_labels` for fetching those IDs. The guide reports that following this instruction returns an empty result. No error or warning appears, so the empty list reads exactly like a label with nothing in it.